**Troubleshooting: eval scores are at zero or lower than expected**

*Symptom.* In an eval that compares prompts, models or configurations on the Claude API, a case shows a 0% pass rate across every variant, or overall accuracy stalls at a level that seems too low.

*Start by suspecting the case.* When nothing passes, a broken case is a more common explanation than a hard one. Work through these checks before drawing conclusions about the model.

1. **Run the reference through the grader.** Every case should ship with at least one gold answer, meaning the expected answer, that really passes the grader. Feeding the reference in as if it were model output is a quick spot check. If it fails, the case or the grader needs repair.

2. **Re-derive the labels.** Sample ten cases and work out the expected answers independently. Wrong labels put a cap on measurable accuracy that has nothing to do with the model. A well-known origin is no guarantee, since widely used benchmarks routinely carry meaningful label error.

3. **Look for unstated requirements.** If the grader needs a particular output, filename or format and the prompt never mentions it, the case is under-specified. Add the requirement, but stop short of turning the prompt into a step-by-step recipe. That is over-specification, which leaves the model with no decisions to make.

4. **Reread the wording.** A case may be failing because it is phrased obscurely. Such a score reports how well the model deciphers prompts. Rewrite the problem in plain terms so that any remaining difficulty comes from the task.